**Vendor intake form, completed for Claude Opus 5**

**Product.** Claude Opus 5, a Claude model from Anthropic.

**Where can it be obtained, and under which identifier?** Seven platforms carry it. Five share one model ID, and the two Amazon Bedrock entries have their own.

| Platform | Model ID |
| :-- | :-- |
| Amazon Bedrock | `anthropic.claude-opus-5` |
| Amazon Bedrock (bedrock-runtime) | `global.anthropic.claude-opus-5` |
| Claude API | `claude-opus-5` |
| Claude Platform on AWS | `claude-opus-5` |
| Microsoft Foundry | `claude-opus-5` |
| Claude Models on Google Cloud (Google managed) | `claude-opus-5` |
| Claude Models on Google Cloud (Anthropic managed) | `claude-opus-5` |

**Is it the newest version?** No. The listed status is Active (legacy), meaning that it remains available while Claude Opus 5.6 is the current Opus model. Developers should consider migrating to Claude Opus 5.6.

**How long will it be available?** The release date was July 24, 2026. Retirement will not happen before July 24, 2027. That date is the earliest possible one rather than a scheduled shutdown.

**How is it priced?** Prices are per million tokens (MTok). Input is $5 and output is $25. With prompt caching, writing to the 5-minute cache is $6.25, writing to the 1-hour cache is $10, and reading from the cache is $0.50.

**Are discounts available?** Requests sent through the Batch API are charged 50% less on input and on output, which brings those two rates to $2.50 and $12.50 per MTok.